Version 1.30.0 of the `ant` CLI is enough for `ant apply` in general, but pointing one Claude API agent file at another as a subagent by path takes 1.40.0 or later. The lead agent's frontmatter sets this block:

```yaml
multiagent:
  type: multiagent_20261001
  subagents:
    type: enabled
    predefined_agents:
      - ./reviewer.md
```

The 1.40.0 minimum covers paths in two places, `multiagent.workflows.predefined_agents` and the one shown here, `multiagent.subagents.predefined_agents`.